**Q: I asked `/claude-api latency-optimize` to help reword my prompt and got an analysis of my code before any mention of hillclimb. Why the detour?**

That analysis is the intended first step. When the Claude model and the effort level are already decided and only wording remains, the workflow looks at your code and maps two things: the places where different phrasing can shorten the wait, and the places where it can't. It draws on the Output tokens lever for this, a lever being one of the changes the workflow knows for cutting time.

After that answer it offers `/claude-api hillclimb` with the goal "Cut latency", once. Hillclimb tests wordings against your project's eval, so a project with no runnable eval has to address that before the run.